**How do I make a worker agent that can only search and read the web?**

*I'm building a cheap research worker in Claude Managed Agents with the Python SDK and don't want it to have every tool. What does the definition look like?*

Switch the whole toolset off through `default_config`, then turn on the two web tools by name. The Claude Cookbook orchestrator-pattern notebook (July 2, 2026) defines its worker this way, with `claude-sonnet-5-5` as the default worker model. Managed Agents is in beta, so the call carries `betas`. The system prompt below is shortened.

```python
import anthropic

client = anthropic.Anthropic()
BETAS = ["managed-agents-2026-04-01"]
WORKER_MODEL = "claude-sonnet-5-5"

worker = client.beta.agents.create(
    name="search-worker",
    model=WORKER_MODEL,
    tools=[
        {
            "type": "agent_toolset_20260401",
            "default_config": {"enabled": False},
            "configs": [
                {"name": "web_search", "enabled": True},
                {"name": "web_fetch", "enabled": True},
            ],
        }
    ],
    system=(
        "You are a search worker researching one focused sub-question for "
        "an orchestrator. Use web_search and web_fetch to find the answer. "
        "Always finish by calling send_to_parent with your report."
    ),
    betas=BETAS,
)
```

Only `web_search` and `web_fetch` remain enabled, and everything else in the toolset is off.